**Reading a `vault_credential_validation` object, field by field**

An `mcp_oauth` credential in a Claude Managed Agents vault (beta, header `managed-agents-2026-04-01`) stores an OAuth access token for an MCP server. The platform re-resolves credentials periodically and renews an expired access token as part of that work. An invalid refresh token or an irrecoverable error from the OAuth server triggers the `vault_credential.refresh_failed` webhook event. To learn the cause, call `POST /v1/vaults/{vault_id}/credentials/{credential_id}/mcp_oauth_validate`, which answers with an object like this:

```json
{
  "type": "vault_credential_validation",
  "credential_id": "vcrd_01ABC...",
  "vault_id": "vlt_01XYZ...",
  "validated_at": "2026-04-29T17:12:00Z",
  "has_refresh_token": false,
  "status": "invalid",
  "mcp_probe": {
    "method": "initialize",
    "http_response": {
      "status_code": 401,
      "content_type": "application/json",
      "body": "{\"error\":\"invalid_token\"}",
      "body_truncated": false
    }
  },
  "refresh": {
    "status": "no_refresh_token",
    "http_response": null
  }
}
```

- **`credential_id`, `vault_id`, `validated_at`** identify what was checked and when.
- **`status`** at the top level decides the next move. `valid` means the token works and nothing needs doing. `invalid` means the grant is gone or the OAuth server refused the refresh with a 4xx, so the end user must re-authorize. `unknown` points to a transient 5xx, 429 or network failure, so wait and retry.
- **`mcp_probe`** names the MCP handshake step that failed. Here the `initialize` step came back with a 401 and `invalid_token`.
- **`refresh`** reports how the refresh attempt ended. It carries its own nested `status`, which is separate from the top-level one.
- **`has_refresh_token`** is `false` in this response, consistent with `no_refresh_token`.

The server rejects this token and there is no refresh token to renew it with. The top-level `invalid` calls for prompting the user to authorize again.